**We run Claude Sonnet 5.5 on Microsoft Foundry with an Azure-hosted deployment. I assume Claude Opus 5.6 will run on Azure in the same way once I change the model name?**

No, and there are two things to correct. First, changing the name is not enough: you have to create a Claude Opus 5.6 deployment in Microsoft Foundry, and your requests then send that deployment's name as the model ID. Second, Claude Opus 5.6 is hosted only on Anthropic. Leaving an Azure-hosted deployment therefore changes where your prompts get processed. That applies when the Azure-hosted deployment you are leaving runs Claude Opus 5.5, Claude Opus 5, Claude Opus 4.8, Claude Sonnet 5.6, Claude Sonnet 5.5 or Claude Sonnet 5.